To test device, network and server connection, Zoom publishes an official tool on GitHub. The partner-built Zoom plugin for Claude, which lives in Anthropic's `knowledge-work-plugins` repository, keeps a list of official Zoom repositories sorted by product or SDK, and its Tooling & Utilities group contains just this one tool. Described there as "Test device/network/server connection", the repository is `probesdk-web`.